**The deprecated `keybindingFlavor` setting in Claude Code**

`keybindingFlavor` is a Claude Code setting that, in versions before v2.1.261, turned on readline conventions for word boundaries in the prompt's editing shortcuts. It is deprecated and has no effect. In Claude Code v2.1.261 and later those conventions apply without it: word shortcuts such as `Alt+B` stop at punctuation, while `Ctrl+W` deletes back to whitespace. These shortcuts can't be remapped in the keybindings configuration file, because that file has no actions for them.